Getting the Slack app, the agent and webhook, the env vars and `bun run dev` done in the order that works can be left to Claude. After `cd managed-agents/slack` and `bun install`, a developer runs:

```bash
claude "walk me through setting this up"
```

Claude reads `skill.md` in the project and leads the remaining steps. This is the guided setup path of Slack × Claude Managed Agents, the anthropics/claude-quickstarts project that replies in-thread to a Slack `@mention`.